**Q: I edit in Descript, and my coworker uses Canva. Can we keep working on a Claude Motion animation outside Claude?**

You can, and your coworker's tool was announced as upcoming. An animation made with Claude Motion, Anthropic's tool for building animated explainers from a prompt, can be opened in Adobe, Descript, HeyGen, Higgsfield, invideo, Luma AI, or Runway when you want to take it further. Descript is among those seven. Canva was listed as coming soon in Anthropic's October 8, 2026 announcement, and so was Captions. Separately, a Claude Motion animation can be downloaded as an MP4 file.